**Three or more reps when one task decides**

When a decision depends on one eval task, run that task at least three times per variant. With only two repeats, a single result flipping shifts the task's score by half. This warning comes from the example-run README of the single-agent-loop-kit (`anthropics/single-agent-loop-kit`), whose own 2026-10-08 run on the Tamberwick Home support desk used two reps per variant and which calls that number thin.